**OpenShell REST-inspected rule**

A REST-inspected rule in NVIDIA OpenShell describes each endpoint with `host`, `port`, `protocol: "rest"` and `enforcement: "enforce"`, followed by a `rules` list of `allow` entries. Each `allow` entry names a `method` and a `path`. The OpenShell v0.1.2 policy advisor guide gives this endpoint as its example, paired with the binary `/usr/bin/gh`:

```json
{
  "host": "api.github.com",
  "port": 443,
  "protocol": "rest",
  "enforcement": "enforce",
  "rules": [
    {
      "allow": {
        "method": "PUT",
        "path": "/repos/NVIDIA/OpenShell/contents/**"
      }
    }
  ]
}
```

The result permits `gh` to send PUT requests to `api.github.com:443` only on `/repos/NVIDIA/OpenShell/contents/**`.